**New to Quora ads here. There seem to be several ways to aim ads at people, and I can't tell which one to pick. Can a Claude plugin help me decide?**

The Quora Ads Optimizer - Automations.app plugin in the Claude marketplace has a skill for that decision, called `quora-ads-contextual-targeting`. It helps you choose among three Quora options: Question Targeting, Topic Targeting and Keyword Targeting. Automations.app lists a second job for the skill as well, which is to separate contextual reach from interest and history, so that the two kinds of reach are not treated as the same thing.